A plant's records sit in several places. Items, sales orders, production work orders, purchase orders, inventory, routings and closed-job operation actuals are ERP data. Assets and maintenance work orders are CMMS (maintenance system) data. MES, historian, quality and planning data arrive as files in a Microsoft 365 export folder. Bringing these scheduled exports and connector feeds together as a single working dataset is the job of `data-consolidate`, a skill in Anthropic's Claude for Manufacturing plugin, found in the GitHub repository `anthropics/claude-plugins-official`.